**There's a charge in my Shop Pay account I have questions about, and separately Claude Duet acted strangely during checkout. Who handles which?**

Those go to two different places. Questions about your Shop Pay account or about a charge belong with Shop support, at https://help.shop.app/en/shop/report-issue/contact-the-shop-support-team. For the odd behavior, tell Claude Duet what happened right in the chat, and it passes your report to Anthropic's team.

If the issue turns out to be a refund, a return, or a problem with the order itself, the store you bought from handles it, so contact the store directly. Shop Pay, Shopify's wallet, is available only in Claude Duet, a research preview for Pro and Max plans in the US.